A data scientist, Rafael, has an Anthropic key in hand and has been told not to put it in any committed file, but he has never stored a hidden value in GitHub. For the Claude Code Action, the value goes into a GitHub secret, a named value that workflows reference by name. Rafael opens his repository's Settings, clicks "Secrets and variables" → "Actions", and then clicks "New repository secret". He enters the name and the value: here `ANTHROPIC_API_KEY` as the name and his key as the value. Clicking "Add secret" saves it. The workflow can now use it with this line:

```yaml
anthropic_api_key: ${{ secrets.ANTHROPIC_API_KEY }}
```